While reviewing a colleague's pull request, Mei wonders whether the Terraform code that lists a tunnel's certificates has to opt in to a beta feature by hand, and what to do if the team later needs another beta value on that request.

No manual opt-in is needed for the tunnel value. The `anthropic_beta_tunnel_certificates` data source in the Anthropic Terraform provider always sends `mcp-tunnels-2026-06-22` in the `anthropic-beta` header.

To send more, Mei's colleague can set the data source's optional `betas` argument, a list of strings. Its values are additions and replace nothing. The header therefore draws on three places: `mcp-tunnels-2026-06-22`, which is always sent; the `betas` configured on the provider itself; and the `betas` listed on the data source. If the data source's `betas` is omitted, the header still carries `mcp-tunnels-2026-06-22` and the provider's `betas`.